Backstage at a theater, a laptop should display the notes from the agent that drafts lighting cues. The developer's first attempt dumps whole event objects to the screen and keeps waiting after the agent has stopped.

With Claude Managed Agents (beta), that subagent works in its own session thread with its own event stream. A Python loop can match on `event.type`. An `agent.message` event holds blocks in `event.content`, and the readable ones have `type` equal to `"text"`. The event `session.thread_status_idle` means the agent is awaiting input, so the loop breaks there.

```python
with client.beta.sessions.threads.events.stream(
    thread.id,
    session_id=session.id,
) as stream:
    for event in stream:
        match event.type:
            case "agent.message":
                for block in event.content:
                    if block.type == "text":
                        print(block.text, end="")
            case "session.thread_status_idle":
                break
```

Notes written before the stream was opened are not replayed.